**I'm new to paid marketing and my boss keeps asking how we're doing overall. What sort of performance questions could I put to Adspirer Marketing Analytics & Attribution?**

The Claude marketplace listing for Adspirer Marketing Analytics & Attribution says that you can ask it what happened and why, and it names several kinds of question. You can ask for blended ROAS (return on ad spend, combined across channels) or for cost per acquisition broken out by campaign. You can ask how spend is pacing against budget. Trend questions work on a week-over-week or month-over-month basis. The listing also says that the plugin answers which channel actually drove a conversion. All of this is asked and answered in conversation, and the plugin only reads the data.